**Division of labor in a Claude API agent loop**

An agent loop on the Claude API splits the work in two. The developer owns the loop and the tools, and Claude owns the reasoning. Claude's part is to request a tool you defined, while executing it falls to your code. A function such as the Python `run_tool(name, tool_input)` below does that job. This version is a hardcoded lookup, whereas a real app would hit a database or an API:

```python
def run_tool(name, tool_input):
    if name == "get_weather":
        return f"Weather in {tool_input['city']}: 95F, sunny"
    raise ValueError(f"Unknown tool: {name}")
```